**Setting `ClearAt` or `OutputConfig` requires a beta system message (Claude API, Go v2 and C# v13)**

Only a system message can carry the beta `ClearAt` and `OutputConfig` settings in the Go SDK v2 and the C# SDK v13, both of which send API version `2026-10-21`. Go users have a second edit to make: every reference to the `BetaMessageParamClearAt` type or one of its constants must switch to the name beginning with `BetaSystemMessageParamClearAt`. In either language, the type on which to set the two values is `BetaSystemMessageParam`.